**PDF pages and coordinates in the Claude API**

PDF pages sent to the Claude API are rasterized server-side, meaning they are converted to pixel images, at sizes the developer does not control. Coordinates that Claude returns refer to the processed image, so positions reported for a PDF page can't be reliably mapped back to it. When an application needs bounding boxes or other locations on a page, rasterize the pages to images yourself and send those images in place of the PDF.